A web-hosting company adds Claude API access to its price list and signs its first buyer, Example Corp. The platform engineer wants trouble in one buyer's traffic to stay that buyer's matter. User profiles serve this: each end customer is registered once, and its requests carry its ID, so a safety enforcement action can apply to that customer instead of the whole organization.

In the Python SDK this takes two calls, one to register and one to send a tagged message:

```python
profile = client.user_profiles.create(
    name="Example Corp",
    access_type="passthrough",
    external_user_details={"reference_id": "cust-123"},
)
message = client.messages.create(
    model="claude-opus-5-6",
    max_tokens=16000,
    messages=[{"role": "user", "content": "Hello"}],
    user_profile_id=profile.id,
)
```

`access_type="passthrough"` marks a customer that buys API access. The first call needs a Developer API key or a `workspace:developer` token, not an Admin API key, and it isn't idempotent, so `profile.id` belongs on the customer record.